**Cutoff dates for Claude Haiku 5.5**

June 2026 is both the training data cutoff and the reliable knowledge cutoff for Claude Haiku 5.5. The second term means the date through which a model's knowledge is most extensive and reliable. Claude Fable 5.2 has the same reliable knowledge cutoff, June 2026. Claude Opus 5.6 and Claude Sonnet 5.6 extend four months further, each with a reliable knowledge cutoff of October 2026.